**The Add a repository dialog and Install GitHub App**

The **Add a repository** dialog in Claude Code's Code Review setup lists only the repositories that the Claude GitHub App can access. If a wanted repository is neither listed nor found by searching in the dialog, the app must be installed. **Install GitHub App** appears in one of two places. When no repositories are listed, it is a button in the dialog. Otherwise it sits at the bottom of the dialog's GitHub organization filter menu. Clicking it opens GitHub's install page in a new tab.